**Four grade bands compared: social studies lessons in `k12-lesson-plan-creation`**

Anthropic's `k12-lesson-plan-creation` skill, in the GitHub repository anthropics/k12-teacher-skills, builds standards-aligned lesson plans. Its social studies reference file divides students into four grade bands, K–2, 3–5, 6–8 and 9–12, and adjusts five things for each band throughout the lesson: background knowledge, source types, analysis questions, the exit ticket and vocabulary. The table sets four of those five side by side, leaving out the exit ticket.

| Band | Background knowledge | Sources | Analysis questions | Vocabulary |
|---|---|---|---|---|
| K–2 | Read-aloud or class discussion, not independent reading | Photographs, illustrations, artifacts, oral histories; dense text avoided | Discussed orally before writing | 4 words at most, defined with visuals or gestures |
| 3–5 | Can be a short informational text (Lexile 600–850) or a teacher-led mini-lecture | Accessible primary sources with some scaffolding, such as sentence-level glosses on hard vocabulary; photographs and short documents work well | Answered in writing | 5–6 words, worked with before source reading |
| 6–8 | Assigned reading or lecture notes, read and annotated independently | More complex primary sources (letters, speeches, political cartoons, data); basic sourcing done independently | Answered in writing | Disciplinary terms emphasized, such as "corroborate," "perspective" and "contextualize" |
| 9–12 | Complex texts, with note-taking and synthesis | Challenging primary and secondary sources, which students source, contextualize and corroborate independently | Push toward argument construction and acknowledging counterevidence | Discipline-specific and college-level terms assumed or quickly reviewed |

Reading down the sources column shows where independence is expected. Grades 3–5 get scaffolding, grades 6–8 handle basic sourcing alone, and grades 9–12 add contextualizing and corroborating. Secondary sources are named only for grades 9–12.